One month per year is the amount of time that HR teams save when routine benefits questions are answered by AI, according to an Anthropic customer case study on the insurance platform Newfront. The saving is credited to Newfront's benefit assistant, which runs on Claude. The same case study puts the assistant's annual volume at hundreds of thousands of inquiries, reducing the burden on HR teams.